`/tag` and `/vim` were both removed from Claude Code in version 2.1.92, dated April 4, 2026. Vim mode itself stayed, and it is toggled through `/config` → Editor mode in place of the old command. A third command changed form in that release: `/release-notes` became an interactive version picker.